The Eligibility Lists endpoints belong to the beta User Profiles area of the Claude API and share the base path `/v1/user_profiles/eligibility_lists`. There are three operations, each using the GET method: List Eligibility Lists returns versions of a list, Get Eligibility List reads one version, and Download Eligibility List retrieves one version's file. None of the three is open to general callers, since Anthropic must have approved a platform for this before it can call them.

```
GET /v1/user_profiles/eligibility_lists
GET /v1/user_profiles/eligibility_lists/{eligibility_list_id}
GET /v1/user_profiles/eligibility_lists/{eligibility_list_id}/content
```